`aws_region`, in an Anthropic Terraform provider block with `platform = "aws"` (Claude Platform on AWS), takes the AWS region of the workspace you're working in. For a new setup, that workspace is one you create yourself in the AWS Console before writing the block. Once it exists, obtain its ID for the required `workspace_id` argument and copy its region into `aws_region`. Here the workspace is in `us-west-2`:

```hcl
provider "anthropic" {
  platform       = "aws"
  aws_region     = "us-west-2"
  aws_account_id = "123456789012"
  workspace_id   = "wrkspc_01AbCdEf23GhIj"
}
```